**Checklist: preserving a rollback path before the first workflow run**

Operators of a self-hosted Claude Managed Agents server should work through this list while the database has never seen a workflow run. A workflow run is the background execution of an agent-written script that starts many agents. It belongs to dynamic workflows, a beta feature.

**1. Know what the first run changes.** Once a single run has happened, releases older than dynamic workflows can't start on that database. A failed run counts too. Going back to such a release means restoring a backup taken before the run, and every later change is lost.

**2. Assume that a run can begin unannounced.** Dynamic workflows are on by default. An agent whose multiagent type is `multiagent_20261001` has them unless its definition turns them off, and it may start a run without anyone asking.

**3. Choose a position.** Keeping the default suits an organization that accepts agent-written code running outside a sandbox. If yours doesn't, or if you want to prevent a first run, turn the feature off with the remaining items.

**4. Prepare the agents.** With workflows off, the server won't start a session with an agent that still has them. List the agents, find those of type `multiagent_20261001`, and have each owner turn workflows off in that agent's workflow settings.

**5. Update the callers.** A scheduled deployment or client that uses an earlier version of one of those agents must be switched to the new version by its creator.

**6. Change the server.** Add these lines to the settings file, not to `.env`, and apply the change:

```yaml
workflows:
  enabled: false
```

This setting doesn't stop runs that are already open. They continue until they finish or someone ends them.